Before writing a single request, Kenji got stuck on a field in his config file. He was building a nightly job for a bike-share operator that would copy each engineer's Claude Code metrics into a database, and he did not know which secret to ask for.

Those metrics come from the Claude Code Analytics API, and the credential that calls it is a Console Admin API key. The API is part of the Admin API and serves organizations that use the Claude Platform. An organization admin creates the key on the Admin keys page in the Claude Console, at https://platform.claude.com/keys/admin-keys, so Kenji's request goes to someone with that role. He can recognize the key by its form, `sk-ant-admin01-...`.

One limit matters if the job grows: a Console Admin API key cannot call the Claude Enterprise Analytics API, which uses an Analytics API key created in claude.ai.